Reviewing outbound logs after a short network outage, security analyst Mei notices several requests from a developer's laptop to the company's model inference host that carry no credentials. The developer, meanwhile, says that his coding session resumed without him typing anything.

Both observations come from how Claude Desktop on third-party (3P) handles a lost connection. After a local Code session loses its connection to the model inference host, which is the host where the configured provider serves the model, Claude Desktop sends `HEAD` requests to that host. These requests contain no API key, no token, and no conversation content.

Once the host answers, Claude Desktop sends **Try again** in the session. It does this up to three times. Mei can match the `HEAD` entries in her log to this reconnection check, which targets the same inference host that her firewall already allows.